**Typed input and text output for a Java tool**

Inside a tool written for the Claude Java SDK's beta tool runner, the helper that executes Claude's tool calls, arguments are already parsed. They arrive as an object of the input class given to the `BetaRunnableTool`, so fields like `input.a` are read directly. The answer has to be a `BetaToolResultBlockParam.Content`, so a string result is passed through the wrapper method `BetaToolResultBlockParam.Content.ofString()`.

```java
@JsonClassDescription("Add two numbers together")
static class CalculateSum {
    @JsonPropertyDescription("First number")
    public double a;

    @JsonPropertyDescription("Second number")
    public double b;
}

BetaRunnableTool calculateSum = BetaRunnableTool.of(
    CalculateSum.class,
    input -> BetaToolResultBlockParam.Content.ofString(
        String.valueOf(input.a + input.b)));
```